**I'm new to Zoom Contact Center on Android and I can't work out where the chat or video object comes from. Do I construct it myself?**

You don't construct it in the examples that ship with the Zoom plugin for Claude (in anthropics/knowledge-work-plugins). Its Android Contact Center patterns ask `ZoomCCInterface` for each service, using one getter per kind:

```kotlin
ZoomCCInterface.getZoomCCChatService()              // chat
ZoomCCInterface.getZoomCCVideoService()             // video
ZoomCCInterface.getZoomCCScheduledCallbackService() // scheduled callback
```

Each pattern stores the result as `val service` on its first line, as in `val service = ZoomCCInterface.getZoomCCVideoService()`, and then goes on to call `init` and later `fetchUI()` on that object. None of the three getters takes an argument in these examples.